Next year's engineering roadmap for a recipe-scaling app for commercial bakeries has one blank cell: the last day that the app's pinned Claude model can still be called. The backend reaches Claude through `AnthropicVertex`, the Python SDK client for Claude Models on Google Cloud (Google managed). Google operates this offering as part of Google Cloud's Agent Platform.

Google Cloud publishes the missing date. Its page "Anthropic Claude models on Agent Platform" gives retirement dates for Claude models and shows which models each region offers:

https://docs.cloud.google.com/gemini-enterprise-agent-platform/models/partner-models/claude

The developer looks up the pinned model there, copies its retirement date into the roadmap, and checks that the intended replacement is offered in the region that the app uses. A script that asks the API for a model list is not an option, because the Google managed offering doesn't support the Models API.